**Why some custom search results are dropped or shortened in Claude Desktop**

If your search server returns 25 hits to Claude Desktop on third-party (3P), at most 10 are used, and any hit missing its `url` field is thrown away. Long excerpts are trimmed too: a `snippet` keeps 1,000 characters, or 600 before Claude Desktop 20.10192.0. The reply must also come within 15 seconds, with a 2xx status and a body of this form:

```json
{"results": [{"title": "...", "url": "...", "snippet": "..."}]}
```

These limits belong to the built-in `websearch` server when it runs with `provider: "custom"` against your `customUrl`.